The `agent_identity.published_key_files` setting, which has no default, adds public keys to the key set for the agent tokens of a self-hosted Claude Managed Agents server. Its entries are paths of PEM public key files, and its use case is rotation of the signing key. An entry has no effect on which key the server signs with. Editing the setting also leaves your web host unchanged: the new list gets there only after you pass it to `export-issuer` and republish the files that it produces.